ory-local-dev is the skill in the Ory Agent Plugin for Claude Code that runs a local Ory stack. The stack has four parts: Kratos for identity, Keto for permissions, Hydra for OAuth2, and a gateway on port 4000. It is intended for building and testing an authentication application without an Ory Network project.